A debate-practice app treats condensing the transcript as internal housekeeping that can't be declined, so its code has no branch for that case and hangs when it happens.

The Claude API doesn't exempt that call. On-demand compaction, in beta with the `compact-2026-09-04` header, runs its summarization under the same safeguards as any other request. It can end with `stop_reason` set to `"refusal"`, and `stop_details` then identifies the policy category behind it. A second outcome, `"end_turn"`, means the call returned no text. Both arrive as HTTP 200 with empty `content`, and for both the application continues without a summary. In Python, with `summary` as the compaction response:

```python
if summary.stop_reason == "compaction":
    history = [{"role": "assistant", "content": summary.content}]
elif summary.stop_reason == "refusal":
    print(summary.stop_details)
```

The debate proceeds on its existing history, and a later turn can try compaction again.